**Telling which builder made a hill-climb report**

What appears on the page reveals which script in the claude-api skill produced an eval hill-climbing report. Trend charts, transcripts placed next to each other, a diff for every round and an exec-summary table, all inside one self-contained `report.html` in the flow directory, come from the full viewer, `build-report.mjs`. A plainer page has a summary table and one row per eval case, where each row carries the primary metric across rounds and links out to trace files. That version is the work of the lite builder, `build-report-lite.mjs`.